**Grants end in an OAuth token, so the OAuth credential validation endpoint should work on them too, right?**

It doesn't. The Claude Managed Agents validation endpoint for OAuth credentials can't test a `wag` credential and returns a `400` error for one. A `wag` credential is the vault credential for workload authorization grants, the beta feature in which your self-hosted server signs a short-lived JWT for an agent and trades it for an access token.

Verify it with real sessions instead. The first test starts a session with only that vault, asks for an MCP tool, and looks for an `agent.mcp_tool_result` event with the tool's answer. Tests with no vault, an unknown agent, and a disallowed scope follow.